**Q: I copied my MCP setup from VS Code's `mcp.json` into `.claude/.mcp.json` for Claude Code. Zero servers load. What's different?**

Two things, and either one alone stops the servers from loading. The first is location: Claude Code expects project MCP configuration in `.mcp.json` at the repository root, not inside `.claude/`. The second is the key name. VS Code's `mcp.json` puts servers under a top-level `servers` key, while Claude Code reads them from `mcpServers`.

Move the file to the root of the repository and rename the top-level key from `servers` to `mcpServers`. Then run `/mcp` in a session to see the connected MCP servers and their status.